A bootcamp instructor named Marcus is planning a workshop on chatbots that answer from stored documents. He wants one notebook that takes students from an empty environment to a working answer, without stitching several guides together.

The Claude Cookbook notebook "How to build a RAG system using Claude and MongoDB" (Richmond Alake, March 6, 2024) spans that path. RAG, retrieval-augmented generation, means the model responds using context fetched from a database. The Python notebook covers three areas:

1. Setting up the development environment, from installing the necessary libraries to configuring a MongoDB database.
2. Handling data efficiently, including creating vector search indexes and preparing data for ingestion and query processing.
3. Using Claude models inside the RAG system to generate precise responses based on contextual information retrieved from the database.

Marcus can map one workshop block to each of those three areas.